Demanding a tool call without disturbing cached content or earlier reasoning is possible on Claude Fable 5.2 as long as the demand is added at the end. A weather app, for example, can follow the newest `user` turn with text saying that its forecast tool is required for this turn and that the response should begin with it. Previous turns stay untouched, which preserves their thinking blocks and prompt cache hits. The added text is sent as a mid-conversation system message, available on some platforms only.